**Five mistaken assumptions about Claude progress updates**

Progress updates are notes that Claude writes between tool calls. Supported models, including Claude Opus 5.6 and Claude Fable 5.2, return them as `thinking` blocks.

**"Every note becomes a `thinking` block."** On Claude Opus 5.6, Claude Sonnet 5.6 and Claude Sonnet 5.5, that happens only to notes longer than a sentence or two. Briefer remarks on those three models still come back as `text`.

**"The feature is limited to the Claude API."** It is also offered on Amazon Bedrock, Claude Platform on AWS, Claude Models on Google Cloud (Anthropic managed and Google managed) and Microsoft Foundry. It is in beta on all of them, under `thinking-display-updates-2026-08-18`. Bedrock's bedrock-runtime takes that name in the request body's `anthropic_beta` array.

**"Zero data retention applies without conditions."** The feature is eligible for zero data retention (ZDR), but Covered Models are subject to restrictions.

**"A quiet stream means something has hung."** Several seconds of silence before an update is normal. The update then streams as `thinking_delta` events and a `signature_delta`, all before the tool call's block opens. With `display: "updates"` and the beta, the first delta that has text identifies the block as an update.

**"An interrupted block should be removed before continuing."** A response that stops early can end with an update standing in for the unfinished work. To carry on, return the assistant message with no changes, then add a `user` message that answers each of its `tool_use` blocks with a `tool_result`.